**Tools and access** and **Scheduled tasks** are two tabs on a channel's Configure page in Claude Tag (Claude in Slack), found on claude.ai. **Tools and access** lists the channel's resolved connections, meaning the systems Claude can reach from that channel, along with any allowed domains. Members can read both lists but can't change them on that tab. **Scheduled tasks** lists the channel's routines, the work Claude does on a schedule, and gives the schedule, status, and last run of each.